A platform administrator manages Claude Code for her university's software group. She has restricted which hooks may run, and she has also turned on one plugin for everyone through managed settings. She needs to know whether that plugin's hooks will run under the restriction.

The restriction is the `allowManagedHooksOnly` setting, and the plugin is force-enabled by managed settings, the administrator-controlled configuration. Claude Code 2.1.101 improved how the two interact: hooks from plugins force-enabled by managed settings run when `allowManagedHooksOnly` is set.

The condition is specific. The 2.1.101 change concerns plugins that managed settings force-enable, which describes hers. She can keep `allowManagedHooksOnly` set, keep the plugin force-enabled in managed settings, and have its hooks run on version 2.1.101.